A runbook for a ferry-schedule announcement service includes a few cURL commands for the Claude API, and its author wonders which credential they expect. He is tempted to export it globally on the build server so that nobody has to think about it again.

Linked billing's cURL samples for the Claude API (the feature is in beta) read `ANTHROPIC_AUTH_TOKEN`. Its value is the access token of the operator service account, the developer's own account that sends requests billed to customers. A global export would be a mistake. The variable should be set only where the cURL requests run, such as the terminal used for the runbook. Wherever SDK or CLI code runs, it must be unset, along with `ANTHROPIC_API_KEY`, because each takes priority over the service account's federation settings.